**Q: I'm new to Claude Code and keep hearing about the redesigned projects. What's left for me to do, and do I have to sit at my desk while it runs?**

Your part in a redesigned Claude Code project, which Anthropic released in beta on September 17, 2026, is to describe what needs to get done. Claude then scopes the request, delegates the work, coordinates parallel threads (the sessions that carry out the work), reviews the outputs and assembles the finished result. You don't need to stay at your desk. The project keeps working after you step away from your computer, and you can steer its progress throughout, even from your phone.